**How charts reach the chat in the assistant-ui Managed Agents quickstart**

Charts in the assistant-ui spreadsheet analyst quickstart are drawn on the client rather than by Claude Managed Agents. The agent supplies the input and its session waits. A card in the thread turns that input into an inline SVG chart, and the app's session controller lets the agent resume by sending a `user.custom_tool_result` with the text "Rendered to the user in the chat." This round trip serves the quickstart's only custom, client-executed tool, named `show_chart`.